Per-skill ROI analysis in Claude Enterprise weighs the cost of a skill (a repeatable workflow) against what that workflow is worth. It takes three steps. First, export the skills table to CSV from the Skills view in Analytics. Second, assign each skill a rough value per run, such as the employee time it replaces. Third, compute the net value each skill has generated:

```
(value per run − cost per use) × total uses
```

The product does not currently perform this calculation, so it is done in a spreadsheet.